Global-MMLU is the benchmark behind Anthropic's multilingual performance data for Claude. It takes the MMLU (Massive Multitask Language Understanding) test set and extends it to 42 languages. Anthropic reports zero-shot scores on it for Claude Fable 5.2, Claude Opus 5.6, Claude Sonnet 5.6 and Claude Haiku 5.5. Each reported number is a percentage of that same model's English score, which is why the English row reads 100% for all four models.